The same settings go to Claude Sonnet 4.6 and Claude Opus 4.6 in an A/B test of an apartment-hunting agent: a fixed reasoning allowance and a beta for reasoning between lookups. Only the Sonnet arm shows thinking between tool calls.

Those settings are extended thinking (thinking type `"enabled"` with `budget_tokens`) and the `interleaved-thinking-2025-05-14` beta. Extended thinking works on both models but is deprecated on both. The beta makes Claude Sonnet 4.6 interleave, although that use is deprecated too. On Claude Opus 4.6 the beta has no effect, because only adaptive thinking interleaves there.

For a fair test on the Claude API, the team should switch both arms to adaptive thinking. Claude Opus 4.6 and Claude Sonnet 4.6 each support adaptive thinking and effort, which is where requests that set `budget_tokens` are meant to migrate.